**Q: Why does Claude's Models API show code execution twice, with opposite values for Claude Haiku 4.5?**

They're two different checks. `server_tools.code_execution.supported` tells you whether the model accepts at least one version of the code execution tool. The top-level `code_execution` capability answers another question: can code that Claude runs inside that tool call the other tools in the request, as in programmatic tool calling?

For Claude Haiku 4.5, `server_tools.code_execution.supported` is `true` and `code_execution.supported` is `false`. Haiku 4.5 therefore accepts the code execution tool, but the code it runs there can't call the request's other tools. If your design relies on programmatic tool calling, check the top-level capability.